Less than 10% of the cost is the figure reported for adapting a full website in real time, where the comparison is sending every interaction through a frontier model live. Alongside it is a speed result: the digital experience adjusts to a browsing customer's activity in under a second. Both numbers come from the customer story Anthropic published about Netomi, the maker of the Agentic Digital Experience product ADX Studio.